**Where `mode` isn't enforced in SSH remote sessions**

`mode` on an `allowedWorkspaceFolders` entry, which can be set to `ro` to make a folder read-only, goes unenforced by a Claude Desktop SSH remote session on a Windows host. It is also not enforced for an entry that is the SSH user's `~/.claude` folder or contains it, with `~` as the obvious example. In that second case, list narrower folders.